**Intapp Celeste on the Claude Marketplace**

Intapp Celeste appears on the Claude Marketplace as a connector, meaning the link through which Claude gains access to Intapp Celeste products. Its listing page is at claude.com/marketplace/plugins/intapp-celeste and carries an "Add to Claude" button. The listing's one-line summary reads: "Securely, compliantly access Intapp Celeste products". The words "securely" and "compliantly" are the listing's own characterization of that access.

Three actions define what a user can do with the connector from Claude: search records, create records and update records. These actions apply across the Intapp Celeste portfolio, so the connector is presented as covering Intapp Celeste products as a group. Because creating and updating are included alongside searching, the connector writes to records as well as finding them. The listing says that this work is done "with secure, compliant retrieval".

The stated purpose of the connector concerns existing ways of working. According to the listing, it is meant to make the workflows that users rely on from Intapp Celeste available to integrate into their Claude projects. The listing adds that this integration comes "with the governance your clients demand", a phrase addressed to users whose own clients set governance expectations. Access, record handling and workflow integration are therefore the three things that the Marketplace listing claims for the Intapp Celeste connector.